Not every clause in a human-written policy maps onto the fields a program has available, and a compiler that converts policy into rules is expected to say so openly when that happens. Where a numbered clause can be mapped, the compiler produces one or more machine-checkable rules for it over the extraction schema. This brief appears at the top of the sample ad policy for Northwind Media Network in Anthropic's claude-cookbooks content moderation example, a document deliberately left as the kind of human-readable prose that a policy team would write.